A smart-home hub uses Claude in two ways. Spoken commands should fail at once and say "Sorry, try again", while the weekly energy summary is worth several more attempts. The developer assumed that this needed two separate clients.

One client is enough, because the Anthropic Rust SDK (beta) accepts `max_retries()` in two places:

```rust
// Default for all requests:
let client = ClientBuilder::from_env().max_retries(0).build()?;
// Only this request:
let message = client.messages().create(params).max_retries(5).await?;
```

On the client builder, the value becomes the default for every request, and `0` disables retries, which suits the spoken commands. On a single call, placed before `.await`, it configures that request alone, so the weekly summary can use `5`. With neither setting, the SDK retries certain errors, such as timeouts, 429 and 5xx responses, up to two times.